**Why did a Managed Agents turn end?**

Two span attributes answer this question in an OpenTelemetry trace from the Claude API. If the turn failed, the `session.error` event that ended it supplies its `error.type`, and the `anthropic.session.turn` span records that value under the same key, `error.type`. If the thread went idle, the `session.thread_status_idle` event supplies a `stop_reason.type`, such as `requires_action`. A thread that never reached idle leaves no such value on the span. The attribute holding the idle reason is `anthropic.session.turn.stop_reason`.